**Checking whether a region applies its configured key**

Passing validation is not enough to show that a region uses its customer-managed encryption key for Claude on Google Cloud's Agent Platform. In the beta Google-managed project data controls, a key that has been validated but is not yet applied still shows `pending`, the same type used during validation, where `error` explains the latest failed attempt. Once the key has passed and is applied, the type is `active`. A region lacking a key reports `not_configured`, and the two remaining types are `failed` and `suspended`. These values appear per region in the `status` map of an enabled `cmek` control.